One connected app, also called a connector, is the limit for a widget that Claude builds on iPhone or iPad, although a scheduled task can bring together content from several. Following each service's terms, including restrictions on automated access, falls to the user. Before such a widget uses a connector, the user's location, Claude itself, or an outside website, it holds until permission is given, and afterward that access works with the Claude app closed. For custom widgets in Claude for iOS, in beta for Pro, Max, and Ultra plans, permission is given by tapping "Allow" in the Claude app.